A data journalist built up a public Claude profile on an Ultra plan, and with a big project finished he is thinking of moving to Pro. His worry is losing the @name that readers know.

He won't. Someone who already has a Claude profile and changes plans keeps the username, and a public profile stays public. What changes on Pro or Max is control over artifacts: he can remove them from his profile page, but he can't add new ones or update existing ones. Any chart he wants added or refreshed should be handled while he is still on Ultra.

His intern on the Free plan can't start a profile at all. Profiles are in beta and can be created only on an Ultra plan.